**Q: I came across a skill called `oncall-setup` in one of Anthropic's GitHub repos. What does it do, and is it a supported product?**

It belongs to oncall-kit (anthropics/oncall-kit), which is a reference implementation. The repository is not maintained and does not accept contributions. In this kit, a skill is a markdown instruction file that tells Claude how to do one job. The job of `oncall-setup` is to bootstrap a Claude-assisted on-call for a channel or repo. It has Claude discover which connectors are available, mine the team's incident history into draft triage playbooks, interview the human for policy, validate against held-out incidents, and install the scheduled routines.